**Q: Tool search and an output-format tweak are both tiny edits. Why does the Claude API cost pass split them up?**

Attribution. A Claude API cost-optimization pass writes one diff per lever (a lever is a single cost-cutting change) so that each effect can be traced to its cause. If tool search with `defer_loading` and a tighter output shape land together and the pass rate drops, you cannot say which one did it, and the same holds for the savings.

Each diff that gets measured reports two things: expected versus measured cost per task, and whether the pass rate held or not. The unit is cost per completed task, not cost per token. Measurement happens only where the user approved the runs, and other diffs remain proposals.